Seven categories of content can outlive the removal of a project in claude.ai's new projects experience: remote sessions, sessions that predate an upgrade from a classic project, scheduled tasks, published artifacts, local files, user uploads and chats. A compliance reviewer at a Claude Enterprise organization should therefore not read a 200 response as proof that every related item is gone, even though it does confirm that the project itself is. The call in question is Delete project in the Compliance API, which needs a Compliance Access Key carrying the `delete:compliance_user_data` scope.